A self-hosted Claude Managed Agents server fails to start when a setting such as `egress.allowed_hostnames` or `egress.gateway_listen` is present but the egress gateway is not enabled. The gateway is off by default, and turning it on is also what lets the server accept `environment_variable` vault credentials. Either remove the other `egress.*` settings or set `egress.gateway_enabled: true`, whose environment variable is `CMA_EGRESS__GATEWAY_ENABLED`.